**`fork_session()` and inherited history (Claude Agent SDK, Python)**

`fork_session()` creates a new session whose message history starts out the same as its source session's. It is one of the session management functions available in `claude-agent-sdk` v0.1.51 and later. Reading both transcripts with `get_session_messages()` confirms the match. In the Claude Cookbook's session browser demo, the source and the fork each returned 3 messages.

```python
from claude_agent_sdk import fork_session, get_session_messages

fork = fork_session(source, directory=DEMO_DIR)
source_msgs = get_session_messages(source, directory=DEMO_DIR)
fork_msgs = get_session_messages(fork.session_id, directory=DEMO_DIR)
print(f"Source has {len(source_msgs)} messages, fork has {len(fork_msgs)}")
```

Here `source` is an existing session ID and `DEMO_DIR` is the project directory.